**Getting fast mode for claude-opus-4-6 from Python**

A developer who wants fast mode on `claude-opus-4-6` needs the change that Anthropic's Python SDK shipped on 2026-02-07, in release 0.79.0. If the goal is only to call the Claude Opus 4.6 model or to use adaptive thinking, the relevant release is the one before it. Both the model and adaptive thinking first appeared on 2026-02-05, when the library reached 0.78.0.